A product manager named Elena plans to show colleagues an AI agent working through a phone app live in a meeting. She has a short slot on the agenda and needs to know how long the audience will wait between one tap and the next.

Android-MCP, the open-source MCP server that connects AI agents to Android devices, gives a figure for this. Under the key feature "Real-Time Interaction", its Claude marketplace listing states that "Typical latency between actions ranges 2-4s." Latency here is the delay between one action and the following one. The range of 2 to 4 seconds is the listing's own claim and is described as typical. Elena can use it as a rough planning number, allowing a pause of about that length between steps such as a click, a swipe or typed text.